A malformed Markdown link can keep a `REVIEW.md` instruction file out of a review by Code Review in Claude Code. The check run wording, "they link to a file this pull request modifies, or carry more links than the review checks", doesn't name bad link syntax, yet it covers this case. Look through the skipped file, and the included files if it is the root `REVIEW.md`, then correct or delete the broken link. This cause is a link the review can't parse.